Oksana, a DevOps engineer at a research lab, hears from a friend that Claude leaves comments on their pull requests. Her lab keeps its code in GitLab and runs everything through GitLab pipelines, so she wonders how to bring Claude into that setup.

Her friend is describing Code Review for Claude Code, a Team and Enterprise plan feature that analyzes GitHub pull requests and is set up through the Claude GitHub App. Organizations with zero data retention enabled can't use it.

For Oksana's lab, the matching option is the GitLab CI/CD integration, a self-hosted Claude integration for GitLab pipelines. Since the lab's work already runs through those pipelines, she should look to GitLab CI/CD to add Claude.